A privacy policy can fall out of step with practice by stating something that no longer describes what the company does, or by saying nothing about a practice at all. The first case, misrepresentation of current practice, is labeled REQUIRED. The second, silence in the policy, is labeled ADVISABLE. This two-way classification is applied to gaps found during sweep mode of policy-monitor, the drift-checking skill in the privacy-legal plugin of anthropics/claude-for-legal.